**Do I download a service account key and upload it to GitLab so Claude Code can use Google Cloud's Agent Platform?**

There is no key to store. For Claude Code GitLab CI/CD (beta) on Google Cloud's Agent Platform, GitLab CI jobs impersonate a service account through Workload Identity Federation (WIF). Configure it in this order:

1. Enable the IAM Credentials API, the STS API, and Google Cloud's Agent Platform API.
2. Create a Workload Identity Pool and a provider for GitLab OIDC.
3. Create a dedicated service account with Google Cloud's Agent Platform roles.
4. Grant the WIF principal permission to impersonate that service account.

Keep the service account limited to only the Agent Platform roles that are required.